**Viewer access on a Claude artifact**

Viewer is an access level you can assign when sharing a Claude artifact. It lets a person open the artifact and read its comments. On most artifacts, Viewers who belong to your organization can also download any files the artifact offers. Most docs you share can be exported by Viewers as Word, PDF, Markdown, HTML or plain text, and that export ability extends to people you invite from outside your organization.